Having inherited a Mac app with built-in video calls, a freelance developer named Ines is unsure which Zoom toolkit it uses and why parts of the interface behave as though a regular meeting were running.

The first check in the Video SDK macOS runbook, part of the partner-built Zoom plugin for Claude, is to confirm the integration surface, meaning the Zoom product that the app is built on. Ines should confirm that the app is a Video SDK custom session flow for macOS and not a Meeting SDK app. Next she should verify that the UI and state are driven by session events rather than meeting semantics.

One condition applies if the app sits on a wrapper platform. The runbook says that wrapper platforms require JS/native bridge synchronization checks, so in that case she adds those to this first step.